"Large Quantitative Models for scientific discovery" is the tagline of a plugin that can be added to Claude from the Claude marketplace. The phrase belongs to SandboxAQ, whose page sits at the address claude.com/marketplace/plugins/sandboxaq. Someone browsing the marketplace for scientific tools would find that line directly beneath the SandboxAQ name, followed by the option labelled "Add to Claude".